**Our Claude API service mixes quick interactive calls with ordinary background calls on the same model. Does a surge in the fast ones count against the ordinary ones?**

If the quick calls use fast mode, meaning they are sent with `speed: "fast"`, they are limited independently in two ways. First, fast mode has rate limits of its own, apart from the standard rate limits, and these apply to every model with fast mode. Second, fast mode has its own ramp limits. A ramp limit caps how quickly your organization's token usage on a model can grow, and the fast mode ramp limits are separate from those for standard-speed usage of that same model. Plan the two kinds of traffic separately. Fast mode is not available on Claude Platform on AWS.